You improved a Claude plugin that is already in your Team or Enterprise organization's library, yet those changes haven't reached the organization. Editing the plugin doesn't update the library. Once a version has been published, the only way to deliver newer edits to the organization is to publish again, which you do from the plugin's page with **Publish to org**.